# Briefing: Navigation Links, Sorting and Field Selection in FHIR Search

**Subject.** The fhir-developer skill in Anthropic's Claude for Healthcare plugin (GitHub repository anthropics/healthcare) includes a pagination reference for FHIR searches, whose results are returned in a wrapper resource called a Bundle.

**Link relations defined.** A link relation is the label that says where a navigation link in the Bundle leads. The reference names five:

| Relation | Target |
|---|---|
| `self` | Current page URL |
| `first` | First page |
| `previous` | Previous page, if not on the first |
| `next` | Next page, if more results exist |
| `last` | Last page |

**Link relations in the sample code.** The reference's Python example builds three of the five. In the excerpt, `_offset` is the starting index, `_count` is the page size, `has_more` is true when further results exist, and `base_url` and `params` form the search URL.

```python
links = [
    {"relation": "self", "url": f"{base_url}?{params}&_offset={_offset}"}
]

if _offset > 0:
    prev_offset = max(0, _offset - _count)
    links.append({"relation": "previous", "url": f"{base_url}?{params}&_offset={prev_offset}"})

if has_more:
    links.append({"relation": "next", "url": f"{base_url}?{params}&_offset={_offset + _count}"})
```

A `self` link is always present. The `previous` link needs a positive offset and steps back by one page size, never below 0. The `next` link needs more results and steps forward by one page size.

**Modifiers for order and content.** The reference also lists search modifiers beyond paging. Ordering by field is done with `_sort`, where a leading `-` means descending, as in `_sort=-date,name`. To receive only chosen fields, use `_elements`, for example `_elements=name,birthDate`. A summary view is requested with `_summary`, for example `_summary=true`.